Who actually performs the request when an agent on self-hosted Claude Managed Agents searches the web or reads a page? The inference provider does, and the work takes place outside the operator's sandboxes. As a result, whatever network rules a sandbox has don't apply to those searches and fetches. This is how the two web tools, `web_search` and `web_fetch`, operate.